**Can I move Claude for Healthcare's local data out of `~/.claude`? I think there's an env var, and that I only give it the parent folder.**

You have it right on both counts. The variable is `$CLAUDE_HEALTHCARE_DATA`, and it overrides the parent directory where Anthropic's Claude for Healthcare plugin keeps local data. Without it, the parent is `~/.claude/data/healthcare`. According to the conventions file `plugins/healthcare/CLAUDE.md` in the anthropics/healthcare repository, each component appends its own name to whichever parent is in effect, so the component name stays out of the value you set. A component is named after the server, not the skill. With the override in place, the contracts skill's server would therefore write to `$CLAUDE_HEALTHCARE_DATA/documents/` instead of `~/.claude/data/healthcare/documents/`.